The BioRender integration for Claude is built on Claude's ability to use remote connectors. Everything the integration offers depends on that capability: searching BioRender's scientific template library, finding a user's own and shared BioRender files, and drafting new figures from a description, a sketch, or a template. A user establishes the link by connecting BioRender to Claude and authenticating with a BioRender account.